Requests are tied to an end customer (a Claude Platform vendor's customer) by attributing each one with the ID of that customer's user profile. On the path where end customers apply to Anthropic for zero data retention (ZDR), each customer gets a profile whose access type is `application`, which is also the default value. The CLI sets it with a flag:

```
--access-type application
```

C# and Go spell the field `AccessType`, Java and PHP spell it `accessType`, and its base name is `access_type`.